Text pulled from a supplier contract PDF looks ragged on a procurement analyst's screen. It has long runs of spaces, stray line breaks, and page numbers sitting between paragraphs. He would like to tidy it before asking Claude for a summary.

The `clean_text` function from the Claude Cookbook guide "Summarization with Claude" is a short Python cleanup step for this job. It uses two regular expressions, which are text-matching patterns. The first collapses any run of whitespace into a single space. The second targets page numbers, meaning digits between two line breaks. Finally, `text.strip()` removes whitespace from both ends.

```python
import re

def clean_text(text):
    # Remove extra whitespace
    text = re.sub(r"\s+", " ", text)
    # Remove page numbers
    text = re.sub(r"\n\s*\d+\s*\n", "\n", text)
    return text.strip()
```

In that guide, `clean_text` runs after text is extracted with `pypdf` and before it is truncated and inserted into the prompt.